**Design note: the Go tool runner puts customization in the handler**

With the beta tool runner in Anthropic's Go SDK, a tool is backed by a handler function, and the runner wraps the handler's output in a `tool_result` block for Claude. The runner has no hook for editing that outer block and does not currently allow intercepting errors before they are sent. Both kinds of customization therefore happen in what the handler returns.

For prompt caching, set `cache_control` on the inner content block. In this handler, `SearchDocumentsInput` is the application's input type with a `Query` field:

```go
searchDocuments, err := toolrunner.NewBetaToolFromJSONSchema(
	"search_documents",
	"Search documents for relevant information.",
	func(ctx context.Context, input SearchDocumentsInput) (anthropic.BetaToolResultBlockParamContentUnion, error) {
		return anthropic.BetaToolResultBlockParamContentUnion{
			OfText: &anthropic.BetaTextBlockParam{
				Text:         fmt.Sprintf("Found 3 documents matching: %s", input.Query),
				CacheControl: anthropic.NewBetaCacheControlEphemeralParam(),
			},
		}, nil
	},
)
```

For failures, the second return value decides the path. A returned error becomes a tool result with `is_error: true` inside the runner. To choose the content yourself, handle the error in the function and return a result instead.

A team that also maintains a Java service will find the same arrangement with exceptions. The Java runner catches anything a tool's function throws and flags the result `is_error: true` automatically, with no current support for stepping in between. Custom content comes from a catch inside the function that returns your own text.

Rust differs from both. Its SDK ships without a tool runner, so a Rust port replaces the runner with the manual tool-use loop.